**Q: Experienced Zoom dev here. When Contact Center work touches auth, REST or cobrowse, which other skills does the Zoom plugin pull in?**

The `build-zoom-contact-center-app` skill names the skills that it chains with, meaning the sibling skills used alongside it in the partner-built Zoom plugin of the anthropics/knowledge-work-plugins repository.

For auth and in-client app identity, it chains with two skills, `zoom-apps-sdk` (`../zoom-apps-sdk/SKILL.md`) and `oauth` (`../oauth/SKILL.md`). Contact Center REST workflows chain with the `rest-api` skill (`../rest-api/SKILL.md`). Cobrowse on web voice and chat channels chains with the `cobrowse-sdk` skill (`../cobrowse-sdk/SKILL.md`). That makes three needs and four skills, with auth and in-client app identity as the only need that draws on two.